**A nightly sync returns fewer rows than yesterday**

The training dashboard at an architecture firm showed 212 course records on Monday and 209 on Tuesday. Kenji, the data engineer, spends an hour hunting for a bug in his import job and finds none.

His job reads the Claude API's List Academy Enrollments endpoint, `GET /v1/organizations/academy/enrollments`, where each enrollment is one member's progress in one Claude Academy course. An enrollment can leave that list without notice, for example when a member leaves the organization or deletes their Claude Academy data. A shrinking count can therefore be normal. Kenji's job should not assume that an enrollment `id` seen once will appear again, and comparing each full pull with the previous one shows which records left.

Access requires an Admin API key with the `read:academy` scope and a Claude Enterprise organization. Claude Platform (Claude Console) organizations and organizations with HIPAA readiness enabled cannot use the endpoint.